Reading Anthropic's documentation while building a sports-recap writer, a developer keeps meeting the same three-letter abbreviation and knows that two arrangements share it. A feature page says only "ZDR", and the developer's notes now contain a question mark beside every mention.

One rule settles them. ZDR stands for zero data retention, and it appears in the names of both Legacy ZDR and Enterprise Frontier Safeguards (EFS ZDR). EFS ZDR is in beta. While it rolls out, references to "ZDR" in Anthropic's documentation outside the Enterprise Frontier Safeguards guide refer to Legacy ZDR.

In practice the developer looks at where the abbreviation appears. On any page other than that guide, a statement about "ZDR" is a statement about Legacy ZDR. To see which Claude API features EFS ZDR covers, the developer uses the feature eligibility table, which lists coverage for each arrangement.